A language-tutoring app stores the ID of each uploaded worksheet and reuses it whenever a learner returns. One learner comes back after a week away, asks Claude about an old worksheet, and the request fails. The Java developer recalls giving worksheets a one-day lifetime.

That lifetime is the cause. In the Claude Files API, an upload made with `expiresInSeconds(86400L)` in the Anthropic Java SDK expires one day after upload, and a message that references an expired file fails. A block such as this one, built from a stored ID, is affected:

```java
DocumentBlockParam doc = DocumentBlockParam.builder()
    .fileSource(storedFileId)
    .build();
```

Expiry can't be changed after upload, so future worksheets need a value that covers how long learners return, up to 7,776,000 seconds (90 days), or no expiry at all. `expiresAt()` on `FileMetadata`, through `client.files()` in SDK 2.56.0 or later, shows a file's expiry.